**`otlpAuthMode` and `otlpHeadersHelper` in Claude Desktop**

`otlpAuthMode` and `otlpHeadersHelper` are two OpenTelemetry keys that Claude Desktop v1.30096.1 (2026-08-13) added to its managed configuration. The first is an enum for collector authentication and takes either `none` or `inference-credential`. The second is a string for an OpenTelemetry headers helper script. Those names are the MDM form, used in plist or registry deployment. In JSON, for a local file or bootstrap remote configuration, both sit under `otlp`:

```json
{
  "otlp": {
    "authMode": "<none|inference-credential>",
    "headersHelper": "<string>"
  }
}
```